Inside a throwaway test project, Devika runs Claude Code with approval prompts switched off. On an older release she still got stopped when it wrote to its own settings folder or her editor configuration, and she wonders what the flag covers now.

The flag is `--dangerously-skip-permissions`, and two releases widened it. Claude Code 2.1.121 stopped it from prompting for writes to `.claude/skills/`, `.claude/agents/` and `.claude/commands/`. Claude Code 2.1.126 went further: the flag now bypasses prompts for writes to `.claude/`, `.git/`, `.vscode/`, shell config files and other previously protected paths.

One check remains. Catastrophic removal commands still prompt as a safety net, even with the flag on. From 2.1.126, Devika should expect writes to her Git directory or shell config to go through without a question.